**Q: Any sample prompts for using Chamelio in Claude?**

Chamelio's listing on the Claude marketplace gives three for its connector:

- "find our MSA with Acme and summarize the key terms"
- "which NDA requests are still waiting on legal review?"
- "start a new NDA request for Anthropic"

An MSA is a master services agreement, an NDA is a non-disclosure agreement, and Acme is a sample company. The first prompt exercises contract search, the second asks about the status of legal requests in progress, and the third starts a new workflow run. In that third case, Claude confirms the values with the user before starting the run in Chamelio.